Someone preparing a leadership update with Anthropic's Operations plugin may need a risk matrix framework or definitions of severity levels in order to describe the risks in the report. Both are found in the risk-assessment skill, which is where the plugin's status-report skill, invoked as `/status-report`, directs anyone looking for them.